**Getting usable bounding boxes from PDF pages with Claude**

To locate tables or form fields on a PDF page with the Claude API, convert the pages to images in your own code, resize each one to the dimensions Claude would process, and upload those images. The returned pixel coordinates then match files you hold. Sending the document itself does not give dependable positions, since its pages become images server-side at a size you cannot set. That server-side rasterization is how Claude's PDF support works.